A training coordinator at a consulting firm is assembling a learning plan for both new developers and team leads. She wonders whether Anthropic's San Francisco conference covered only basics or also reached organizational questions.

Code w/ Claude SF 2026, Anthropic's annual developer conference, spanned both ends. Anthropic's recap of May 12, 2026 describes sessions that ranged from prompting and model selection to architecting skills and scaling AI-native engineering teams. The formats varied as well. There were live coding sessions, customer deep-dives, and hands-on tutorials, which Anthropic used to show what the narrowing distance between an idea and production software looks like today. For her plan, the coordinator can point newer developers toward the prompting and model selection material and point leads toward the sessions on scaling teams. Keynotes and breakout sessions from the conference were posted on YouTube.